Two separate needs come up when Claude uses Chrome from the Claude Code VS Code extension, and each has its own entry in the chat panel's prompt box. Giving Claude something to do in the browser calls for `@browser` followed by the task, once the Claude in Chrome prerequisites have been checked. Looking at the state of the Chrome connection, or managing it, calls for `/chrome`.